**Procurement already signed a Priority Tier commitment for Haiku 4.5, so I've marked capacity as "done" on our Claude Haiku 5.5 rollout plan. Anything I'm missing?**

Reopen that item. Claude Haiku 5.5 does not support Priority Tier, so a commitment that your organization holds on Claude Haiku 4.5 has nothing to attach to on the newer model. It will not follow your traffic when you change the model ID from `claude-haiku-4-5` to `claude-haiku-5-5`.

Treat capacity for Claude Haiku 5.5 as its own planning task, separate from the code changes in the migration. While you size it, use fresh token counts: the same input text produces approximately 30 percent more tokens on Claude Haiku 5.5 than on Claude Haiku 4.5, with the exact increase depending on the content.